Archiving a message, toggling its star, changing its read status and managing its labels are all things a listener script can do in the email-agent demo (anthropics/claude-agent-sdk-demos). According to the demo's UI State and Components Specification, the TypeScript `ListenerContext` has a method for each job: `archiveEmail` archives, `starEmail` and `unstarEmail` handle stars, and `markAsRead` and `markAsUnread` handle read status, each given an `emailId` string. Labels go through `addLabel(emailId, label)` and `removeLabel(emailId, label)`. None of them produces a value, because all resolve as `Promise<void>`.

```typescript
await context.addLabel(email.messageId, 'Finance');
await context.markAsRead(email.messageId);
```